**Compliance API user preferences endpoint (beta)**

The user preferences endpoint of the Compliance API on Claude Platform is in beta. Its behavior changed on January 5, 2027: it now withholds the saved instructions of some members. The withholding affects some members only, and the update is titled "Compliance API withholds some members' saved instructions."